The session outputs directory, `/mnt/session/outputs/`, is the return path from an agent to the host application in Claude Managed Agents (beta). Any file that the agent writes there during a session is captured by the Files API automatically, with no upload call by the developer or the agent. Afterwards the host can list the captured files and download them. The directory is part of cloud sandboxes, the containers that run in Anthropic's infrastructure. A self-hosted sandbox, which runs tools in the developer's own container, has no `/mnt/session/outputs/`.